The `--agents` flag in Claude Code accepts the path to a JSON file in place of an inline JSON object when the command also includes `--print` (`-p`), which runs non-interactively. In an interactive session the file form is refused, and the subagent definitions must be inline JSON. Before v2.1.281, `--agents` accepted only inline JSON and treated a file path as invalid JSON.